A compensation analyst is drafting an offer for an assistant store manager and needs to know whether the job can be salaried without overtime. Last year's salary figure is in her spreadsheet, but she doubts it is still right.

Her doubt matches the guidance in Anthropic's wage-hour-qa skill, part of the employment-legal plugin in anthropics/claude-for-legal. The skill lists exemption salary thresholds among the items whose currency Claude must verify, at both federal and state level. Its reason is that several states index their thresholds annually and several have tiered thresholds by employer size.

For the question "Is this role exempt?", the skill routes Claude to research rather than recall. Claude looks up the applicable federal and state salary thresholds, verifies the current amounts and any employer-size tiers, and researches the applicable duties test or tests as well.